Only one place in the sandbox hands files back to the caller of the Claude API's code execution tool. Every Bash command Claude runs through `bash_code_execution` receives a fresh, empty directory, and at completion the tool collects what lies directly at its top level, listing each file by `file_id` in the result's `content` list. A chart left in `/tmp` or tucked into a subfolder is not part of that collection and stays behind in the container. Commands refer to this per-call directory as `$OUTPUT_DIR`.